**Q: Closing out the change ticket for our rollback of self-hosted Claude Managed Agents. Should re-enabling idle cleanup be the last item before I mark it done?**

Track it as a follow-up, because it may not be safe on rollback day. Idle cleanup deletes the `/workspace` files of sessions that have been idle for a set time, and it stays off while either condition holds:

* You run 0.17.x or earlier. Wait until you upgrade again.
* You recently restored a database backup. Wait until your usual idle limit, such as 7 days, has passed since the restore.

In the meantime, idle sessions keep their files, so someone needs to watch disk space. When neither condition applies, copy the files that you want to keep and then restore the limit. Days with cleanup off count as idle time.